**Who controls the accounts when a district adopts Claude for Teachers, and what can they do?**

The school or district's own administrators manage the accounts in Claude for Teachers for schools and districts. They add and remove staff, set policies, and see adoption across schools. Qualified schools and districts also receive Anthropic's suite of Enterprise features, like role-based access control and single sign-on. Anthropic has offered this centrally managed version to U.S. K-12 schools and districts since August 28, 2026.